A research notebook product stores its system prompt per conversation, yet an on-call engineer comparing logged requests finds the prompt changed within one notebook. He cannot tell whether the user pressed "start over" or the code regressed.

On Claude API models with preserved thinking, including Claude Mythos 5.2, earlier `thinking` blocks stay valid only while the system prompt, tools and messages before them match what produced them. The prompt therefore stays frozen and is rendered again only at three deliberate boundaries. The first is a new conversation. The second is a reset that the user invokes. The third is a request after compaction (condensing the history) that sends no thinking blocks.

Each boundary should be declared in the logs when it happens. With that entry in place, the engineer can see that the prompt diff at the "start over" click was intended and not mistake it for a bug.